**Using gcloud sign-in or in-app Google sign-in with Claude Desktop**

To rely on each user's gcloud CLI sign-in, pick the **Cloud vendor profile** credential kind and put nothing in **GCP credentials file path**. To have users sign in to Google inside the app, devices need Claude Desktop 19.28495.1 or later, the credential kind is **Interactive sign-in**, and your own Desktop-app OAuth client supplies the **Google OAuth client ID** and **Google OAuth client secret**. Both options are on the Enterprise Admin Console's **Connection** page for Claude Desktop 3P when the provider is Claude Models on Google Cloud (Anthropic managed).